**How to introduce a classifier in a repository that accepts fork pull requests**

These steps cover custom classifiers in Claude Approvals, a public beta for Team and Enterprise organizations. A classifier answers a question about a pull request, and its `def.yml` can list `tools` that extend what a run does.

1. **Name the classifier in a rule.** A `repo/` classifier runs only when a matching rule names it in an `if`, an override's `if`, a `reuse` condition, or `advisory`. On a pull request from a fork, it also doesn't start before a maintainer vouches for the commit.

2. **Assume outsiders can influence the tools.** Listed tools work on pull requests from forks and outside contributors, and an author can write text that steers their use. `findings` reads parts of the review threads, opens new ones, and resolves or reopens its own, with 16 open at most. `comment` posts one comment of up to 5,000 characters. `code` reads beyond the diff and is read-only.

   ```yaml
   tools: [findings, comment, code]
   ```

3. **Know what observe mode hides.** While the policy file says `mode: observe`, or every rule that names the classifier and matches a changed file says so, only `findings` and `code` stay active. The `comment` entry above is dropped, as `labels` and `reviewers` would be. Approvals can list new findings in the comment that explains its verdict, so look there if no new review threads appear.

4. **Prepare for a wrong reviewer.** If you later add `reviewers` and a run adds someone who can't approve, first merge a prompt change that stops adding that person. Allow five minutes, then comment `@claude approvals rerun` on the pull request.